New hires at a landscape design firm fill in an onboarding form, and the developer behind it wants one checkbox to file "please give me a bigger Claude budget" on their behalf. She searches for an endpoint that submits such an ask and finds none.

The Spend Limits API, available to Claude Enterprise organizations only, cannot create these asks. A spend limit increase request comes into being when the member clicks **Request more usage** in claude.ai. It then has the status `pending`, which means it is awaiting admin action. The form should therefore tell new hires to click that button themselves. The API covers the later steps: `GET /v1/organizations/spend_limit_increase_requests` lists requests, and the `/{id}/approve` and `/{id}/deny` endpoints under that path resolve them. The calls need an Enterprise Admin API key with `read:spend_limits` for `GET` and `write:spend_limits` for `POST`.